**Templates and custom questions in smart reports**

A smart report template steers Claude's analysis toward a set of questions. Before running a smart report on a Claude Enterprise plan, you can select a pre-built template or one you've saved, then customize its questions to your specific requirements. If you added custom questions, the report's "Answers to custom questions" section shows the answers together with the sessions that informed them. Questions about restricted topics aren't allowed.